**Our proxy logs only the first SSE event. Good enough for model attribution?**

*It grabs model and `usage.service_tier` from `message_start` and ignores the rest. We're adopting server-side fallback (beta) on the Claude API.*

Not after a mid-stream refusal. In that case `message_start` names the requested model, because that model opened the stream, and a different model finishes the reply. The proxy has to keep reading. The model that took over is in the last `fallback` block's `to.model`, and also in the `fallback_message` entry of `usage.iterations` in the final `message_delta`.

`usage.service_tier`, `usage.inference_geo` and `usage.speed` all come from `message_start`, so they describe the attempt that opened the stream. Label them that way in your logs instead of attributing them to the model that completed the message.